**Briefing: reporting after acquiring two teams on other clouds**

Our reporting job was built for a Claude Console organization. We now also own one team on Claude Platform on AWS and one on Claude Models on Google Cloud (Anthropic managed). This briefing covers what we can read from each.

All three offer the beta Usage and Cost Analytics endpoints, `GET /v1/organizations/analytics/usage` and `GET /v1/organizations/analytics/cost`. The credentials are not shared.

- **Console:** an Admin API key or an `org:admin` OAuth token, as today.
- **AWS team:** the IAM actions `ListAccountUsage` and `ListAccountCost`. A request sees only the workspaces in its endpoint's region, so workspaces in two regions need two requests.
- **Google Cloud team:** calls go to the organization-level base URL, with `usageAnalytics.list` for `/usage` and `costAnalytics.list` for `/cost`.
- **Claude Enterprise,** should we add an organization of that kind: a `read:analytics` key.

History is where the platforms part ways. The analytics endpoints accept a start date only on or after 2026-01-01 and within the last 456 days. Anything earlier needs the legacy Admin API reports, which have no date floor, and those are unevenly available:

| Platform | `usage_report/messages` | `cost_report` |
| --- | --- | --- |
| Console | yes | yes |
| Google Cloud (Anthropic managed) | yes | no |
| Claude Platform on AWS | no | no |

Both legacy paths sit directly under `/v1/organizations/`. For dates outside the analytics window, these APIs give us usage and cost for Console, usage alone for the Google Cloud team, and nothing for the AWS team.